Someone looking in the Claude marketplace for English-language skills aimed at Nuvemshop will find a plugin that packages 10 of them together. Guidance for Poptin is also offered with it, described in the listing as optional. The plugin's full name is Nuvemshop Sales & CRO Skills - Automations.app.